The organization switcher in Anthropic's Verification Portal is the current organization's name, shown at the bottom of the sidebar; click it to select another. One group has to be careful with it. A company offering Enterprise Frontier Safeguards (EFS) to its customers must not switch to its internal organization, nor open the portal from that organization, until the internal organization is linked to the one serving customers. Either action can block the link.